A Claude API stream that stops after a fixed number of seconds in a Ruby application may be hitting a limit that the application set itself. The Anthropic Ruby SDK ends a stream once its running time passes an explicitly configured `timeout`. Check both places where the value can come from: the `Anthropic::Client.new` call and the `request_options` of the request. In the code below, the stream cannot outlast five seconds.

```ruby
anthropic = Anthropic::Client.new
stream = anthropic.messages.stream(
  max_tokens: 1024,
  messages: [{role: "user", content: "Hello, Claude"}],
  model: :"claude-opus-5-6",
  request_options: {timeout: 5}
)
```